At the end of each month, Beatriz, a department head, retypes the same request to Claude for a rundown of her team's spending. She would like a short name she can type to get it.

A command in a Claude plugin does this. A command is a single Markdown file under `commands/` with a `description` in its frontmatter:

```markdown
---
description: Summarize this month's expense reports
---

List this month's expense reports with their totals and approval status, then summarize them in three sentences.
```

How it runs depends on the app. In Cowork and Claude Code, Beatriz runs it by typing its name, here `/expense-reports:summarize` for the plugin named `expense-reports`. In chat, the same command loads as a skill, and Claude applies it when the task fits. There she would simply ask for a summary of this month's expense reports.